Allowing a script in Claude Code depends on the session checking each call that the script goes on to make. For that reason a person's mod cannot run the model's REPL script itself even after an allow: a match is refused without consulting any rule, and the script remains on record up to the person's next prompt. What the mod can do is hand the script along by calling `next`. This handling of scripts is part of the sec-default mod.